**Project ID versus project number when connecting Google Cloud to Claude Tag**

Writing a resource name with the Google Cloud project ID where the project number belongs is a common mistake when connecting an identity to Claude Tag. Entering a default service account is another. Either one usually explains why an entry fails to match the form its field describes. The symptom is a rejected value in the **Workload identity provider** or **Service account to act as** field of the **Connect a Google Cloud identity** dialog.